**Q: FedRAMP High requirement. Claude Platform on AWS OK? It has AWS in the name.**

Use Claude in Amazon Bedrock for that. Organizations that require FedRAMP High should choose Bedrock, and so should those that need AWS to be the sole data processor or that need AWS-operated Claude. Bedrock runs entirely on AWS-controlled infrastructure, with AWS as the operating party.

The name can mislead. Claude Platform on AWS is operated by Anthropic, and Anthropic is the data processor for inference inputs and outputs. AWS contributes the authentication layer, IAM-based access control and billing through AWS Marketplace, which makes it a commercial integration for access and billing and not an AWS-operated service.